A design lead set up her company's components and colors for Claude some time ago and wants to bring that setup into the newer version. The new, integrated Claude Design from Anthropic has a revamped Design Systems feature, managed in Settings > Design Systems.

To bring an existing design system over, she moves it from the Artifacts page in Claude. After the move she chooses "Finish setting up," and Claude reorganizes the files so that she can preview and edit them. This can't be undone, which she should know before she proceeds.

Each design system becomes an artifact that Claude can use in any conversation, including in Claude Code. Her components are therefore available when she chats with Claude and when she works in a Claude Code session.